**Fixing `human_review_on_with_external_storage`**

`human_review_on_with_external_storage`, an HTTP 400 error from the Claude platform's beta Workspaces API, has two fixes. The first is to set `human_review` to `disabled`. The second is to set `safeguards_storage` to `internal`. Both settings belong to `inference_data_privacy`, and the error means the request would have left human review enabled with `safeguards_storage` on External Storage.